Marek administers sign-in for his university's Claude apps gateway. The identity provider (IdP) returns group membership inside a list of objects, and only some entries matter. Sign-in traffic also has to pass through a proxy on a host where `NO_PROXY` is set.

Claude Code 2.1.331 (November 23, 2026) added a gateway option for each problem.

For the groups, `oidc.groups_jsonpath` reads them from the matching entries of a list of objects. It accepts a small subset of JSONPath, the query syntax defined in RFC 9535, so not every JSONPath expression is available.

For the proxy, the release added an environment variable:

```bash
CLAUDE_GATEWAY_IDP_CONNECT_BY_HOSTNAME=1
```

It works together with `oidc.use_proxy: true`. With both in place, sign-in requests hand the proxy the hostname of an `https` IdP even when `NO_PROXY` is set.